Checking only the messages that end customers submit leaves half of the exchange unexamined. A lightweight model should also look at Claude's replies, and whatever lies outside the product's task is declined in either case. Builders can learn the input check from the guide "Mitigate jailbreaks and prompt injections." This two-way check is the "screen requests and replies" guardrail, which helps keep the product-enforced limits of a non-promptable offering working.